List Sessions, `GET /v1/sessions`, is the beta Claude API endpoint that returns a list of Managed Agents sessions. Besides `api.anthropic.com`, it can be called on Claude Platform on AWS and on Google Cloud (Anthropic managed). Each of the two platforms has its own URL and its own way of authenticating.

- Claude Platform on AWS uses the host `aws-external-anthropic.$AWS_REGION.api.aws`, and requests are signed with AWS SigV4.
- Google Cloud (Anthropic managed) uses the host `claude.googleapis.com`, and requests carry a Google Cloud access token as a bearer token.